Users of a trip-planning agent keep closing the tab before their itinerary appears. The agent, built on Claude, produces thorough plans, but the product manager would gladly accept slightly rougher ones that arrive sooner.

The lever for this on Claude Platform is an elapsed-time clock. It has two parts: tell the model that time matters, and show it how much time has elapsed. For the trip planner, that means stating that a traveler is waiting and supplying the running time as the agent works.

In Anthropic's tests, runs with this treatment took 7% to 47% less time. The price was a few points of score, so the clock is a tradeoff and some quality is given up. The range is wide and the results are Anthropic-internal and directional. The team should measure both finishing time and itinerary quality on its own requests before keeping the change.